`managed-agents-2026-04-01` is the beta header that Claude Managed Agents requires for agent configurations, the reusable, versioned definitions of an agent's model, system prompt, tools, MCP servers and skills. A beta header opens access to a feature before it becomes part of the standard API. Agent configurations are in beta on every model, and this is the header value listed as required for them:

```
managed-agents-2026-04-01
```